Credentials for a Zoom Team Chat integration are gathered from an app's config, so the app has to be created and configured first. The Team Chat get-started guide in the Zoom plugin for Claude (Anthropic's knowledge-work-plugins repository) gives three actions in order: create the app in Zoom Marketplace, set its scopes and feature settings, and collect the credentials. The app type to create in Zoom Marketplace is a General App (OAuth).